Whether a vendor may train on customer data, whether it is liable for AI errors, and whether it announces model changes are questions that an acceptable use policy doesn't answer, since that policy lists only what the customer is barred from doing with the AI. A user who supplies nothing but that policy should be asked for the service agreement or AI addendum, and one who supplies no terms should be asked for the contract language itself. This reasoning and these instructions to Claude come from vendor-ai-review, a skill in Anthropic's ai-governance-legal plugin (claude-for-legal repository).